Should an infrastructure-as-code migration build fresh issuers, service accounts, and rules for Workload Identity Federation on Claude Platform when some were set up by hand earlier? It should not. List the existing ones through the Admin API, for example with `client.organization.federation.issuers.list()` in the Python SDK, and bring them into the tool's state by importing. This applies to whatever was previously created in the Claude Console using the **Connect workload** wizard.